**I've spent months setting up skills and connectors in Claude. If I try Claude Duet, do I have to rebuild all of that for a different assistant?**

No. Claude Duet (research preview) runs on the Claude account you already have, so the memory, skills and connectors you've set up in Claude are available to it. Connectors are the links between Claude and your other apps, such as email or a calendar.

Claude Duet and the Claude app are two separate apps, but the Claude inside each is the same Claude. What changes is how you work with it. In the Claude app you open a chat and work on something alongside Claude, while Claude Duet is a proactive agent that you message like a coworker and that messages you too.